**Tool inputs and results seem sparse in Claude Duet transcripts. Should I raise the byte caps?**

`tool_use_input_max_bytes` and `tool_result_max_bytes` control truncation of the blocks that are returned, and a cut block shows `"truncated": true`. Your gap likely has another cause: Claude Duet transcripts leave content out. The Compliance API's remote session endpoints return these sessions to Claude Enterprise organizations in beta, with `product_surface` set to `claude_duet`, and the omissions include:

- memory, internal tools, and many other tools' inputs and results
- Claude's side of voice calls
- helpline and election information banners
- Claude's earlier turns, if the session was moved from another product

That list isn't exhaustive, so other content can be missing too.